A startup founder is about to move his company's crypto bookkeeping into TRES Finance and wants to have everything ready before he sits down, so the session is not spent hunting through email.

The `tres-onboarding` skill of the TRES Finance plugin for Claude Code, which runs the full setup of a new account, has Claude ask for three pieces of context up front, in plain text with no widgets or forms:

- the entity, customer or account name;
- any wallets or exchange accounts the user already has ready, whether as a file, a list or something similar;
- whether the user has a target date in mind for the onboarding.

He can therefore prepare his company's name, gather his wallet list or file, and decide whether he has a date in mind. The name he gives appears in the roadmap Claude shows next.